**`workflow-hardening.yml` in claude-code-action**

`.github/workflows/workflow-hardening.yml` is a check in the anthropics/claude-code-action repository. It fails when a job that runs the Claude Code action or mentions `ANTHROPIC_FEDERATION_RULE_ID` lacks the egress-firewall runner (`runs-on: ubuntu-24.04-firewall`) or auto permission mode (`--permission-mode auto`). It also fails when the network allow list, `.github/egress-firewall.yaml`, is missing, is empty, is not `mode: enforce`, or names a host with `*`. A job that calls Claude another way is invisible to it, so new workflows should be checked by hand too.